**Repeat approval: what it issues and what it leaves alone**

A repeat approval, in Linked billing under the Claude Platform OAuth beta, means sending an already linked customer to approve your app again with an unchanged `scope`. On an active connection without a refresh token (the customer never approved `offline_access`), it yields a new access token, and you shouldn't unlink beforehand. It revokes nothing, though. An access token that leaked survives the repeat approval, so in that case unlink the customer before asking them to approve.